**Server duties and client duties in Zoom Video SDK token testing**

The Video SDK Token Contract Test Spec, part of the video-sdk skill in the partner-built Zoom plugin in Anthropic's knowledge-work-plugins repository, assigns different checks to the backend and to the client apps.

| | Backend | Clients |
| --- | --- | --- |
| Role | Signs the token | Request the token and join with it |
| Form of check | Required assertions | Five-step smoke test on all platforms |

**On the server.** Tokens must be signed with `ZOOM_VIDEO_SDK_KEY` and `ZOOM_VIDEO_SDK_SECRET`, and those values come from server config. A further assertion covers what is sent back: the response must not expose secret material.

**On the clients.** The smoke test is the same everywhere. A client first requests a token using the same `sessionName` pattern and a unique `userName`. It joins the session with the returned token and confirms the join success callback or event. After that it starts local media and verifies the participant state event. The last step is to leave the session and verify the cleanup callback or event.

**When platforms disagree.** Two of the spec's failure diagnostics deal with results that differ from one client to another. If `join failed/auth` shows up on a single platform only, the instruction is to compare claim payload handling, meaning how the statements inside the token are treated, along with SDK version differences. If joining succeeds on native clients but not on Unity, a pattern written as `works native, fails Unity`, the instruction is to validate that the wrapper supports the same join and token expectation for that version.